Knowing when a Zoom Windows Meeting SDK app has really entered a meeting depends on a callback, since a successful return value from `Join()` does not establish it. In the example from the Zoom plugin's authentication guide (`anthropics/knowledge-work-plugins`), the global flag `g_inMeeting` becomes true only inside the meeting listener:

```cpp
void onMeetingStatusChanged(MeetingStatus status, int iResult) override {
    switch (status) {
    case MEETING_STATUS_INMEETING:
        g_inMeeting = true;
        break;
    }
}
```

The signal to wait for is therefore `MEETING_STATUS_INMEETING`, delivered through `onMeetingStatusChanged`.